**Q: Which managed-agent templates in anthropics/financial-services are for private equity, and how do they differ?**

There are two. `valuation-reviewer` ingests GP (general partner) packages, runs valuation and stages LP (limited partner) reporting; its leaf workers are package-reader, valuation-runner and publisher, and only publisher has the `Write` tool. `statement-auditor` audits LP statements before distribution, using statement-reader, reconciler and flagger, with flagger the only holder of `Write`. Each has its own steering event, the message sent to the Claude Managed Agent session. The first line below is for `valuation-reviewer`, where portco means portfolio company, and the second is for `statement-auditor`, where NAV means net asset value:

```
Review portco valuations for fund <X> as of <date>
Tie out statement batch <id> against <fund> NAV pack
```